A C++/CLI wrapper, the layer that lets C# code use a native C++ library, needs a safe way to fire events when native callbacks arrive on background threads. The Zoom plugin's Video SDK Windows guide (partner-built, in Anthropic's knowledge-work-plugins repository) divides the work. Inside `onVideoFrame`, still on the native thread, the YUV frame becomes a managed Bitmap and the event is fired. The wrapper does not switch threads, so the C# code handling the event must marshal it to the UI thread. The guide calls this Pattern 7, Thread Marshaling.

```cpp
// Fire event - consumer must marshal to UI thread
wrapper->FireVideoFrameEvent(bitmap);
```